Picking the model for an inexpensive subagent in Claude Managed Agents (beta) comes down to one question: is the delegated job mostly bulk reading, or does it call for more judgment? For a worker that takes one well-scoped question, searches, reads and reports findings with sources, the answer is Claude Haiku 5.5. Where the assignment demands more discernment from the worker, step up to Claude Sonnet 5.6. Either agent is then listed in the coordinator's multiagent roster.